A document control clerk often gets vague notes like "something's missing for this part" and loses an afternoon working out what. He would rather be told exactly what to fetch.

Step 7 of the `supplier-quote-request` skill in Anthropic's Claude for Manufacturing plugin produces that kind of note. Claude lists every element of a complete supplier quote package that could not be located, giving what it is, why it matters and where it should have come from. The skill calls this list its "most-used output" and requires each item to be specific enough to act on without further investigation. Its example of an acceptable entry is "no material specification found; the drawing title block references SPEC-QS-114 which is not in the library", in place of "material spec missing." The first wording hands the clerk a document number and a place to look.